Suppose a team wants Claude, working in a Slack channel through Claude Tag, to clone a GitHub repository and read its issues and pull requests while being unable to push code, open pull requests, or leave comments. The setting for that is the **Read-only** level on the repository. It restricts the Claude GitHub App in channels. A one-to-one DM from a member with a connected Claude account runs on that member's own account, so the restriction doesn't apply there.